# A planning conversation: scripting tool access with Claude Tag Bundles

*Two engineers at a Claude Enterprise organization discuss the Claude Tag API, the beta that configures Claude Tag (Claude as a teammate in Slack).*

**Imani:** Each new team channel needs Claude to reach that team's tools. Can a script handle it?

**Tobias:** Yes, with a Claude Tag Bundle, which is a named set of access to our tools. The API attaches one to a channel or to a workspace.

**Imani:** Attaching only, or editing too?

**Tobias:** Both. It changes a Bundle's instructions, GitHub repositories, loaded plugins, service credentials, and allowed or blocked domains.

**Imani:** The last two matter most to me. How are they handled?

**Tobias:** Each has its own endpoints. On the credential side there are credential types and limits to respect. On the domain side there are match fields, and limits as well.

**Imani:** So if I send a change, it's applied?

**Tobias:** Not always. Bundle rules and limits determine what's accepted, and the API may refuse a change. The script has to treat refusal as a possible outcome.

**Imani:** And afterward, is there any trace of what we did?

**Tobias:** Claude Tag changes record events in the Activity Feed.

**Imani:** What does the script need to start?

**Tobias:** Claude Tag set up with at least one Slack workspace or Enterprise Grid, an Enterprise Admin API key with `read:claude_tag` and `write:claude_tag`, and the `experimental-claude-tag-2026-10-21` beta header, which the SDK sends for us. Connecting a workspace stays in claude.ai.